Applications that send big images should expect higher visual token counts on Claude Haiku 5.5. Take a picture measuring 2,000 by 1,500 pixels: it uses roughly 2.5 times as many visual tokens as on Claude Haiku 4.5. That model and earlier Haiku models shrink anything beyond 1,568 pixels on the long edge or 1,568 visual tokens, under the standard tier. Claude Haiku 5.5 downscales only past 2,576 pixels on the long edge or 4,784 visual tokens, the limits of the high-resolution image tier.